**Showing Claude the structure of a prompt**

To help Claude see how a prompt is organized, give each distinct portion its own container with a visible start and end. Sales data can go in one container, for example, so that it stays separate from the analysis steps written around it. The container is made by putting an opening marker such as `<sales_records>` before the content and the matching `</sales_records>` after it. Wrapping sections in XML tags like these creates clear delimiters between the parts of the prompt.